A map-tile hosting company has a standards-based log client in production and would like to reuse it for Anthropic access records, doing the Merkle math locally. The Access Transparency transparency log (beta) allows this. It follows C2SP tlog-tiles, and its primary interface is hash tiles, static cacheable batches of tree hashes. From them a client can compute inclusion proofs (an event is in the log) and consistency proofs (the log only grew), so the proof endpoints are just a convenience. The client must support ECDSA note keys. A generic one also needs a thin wrapper that sends the `x-api-key` and `anthropic-version` headers, and adds the `organization_id` parameter when the key belongs to a parent organization. Endpoints and response shapes may change during the beta.